Claude Code on the web, Anthropic's cloud sandbox for Claude Code sessions, uses a custom proxy service that transparently handles all git interactions. Inside the sandbox, the git client authenticates to this service with a custom-built scoped credential. The proxy verifies that credential and the contents of the git interaction, for example ensuring that it pushes only to the configured branch. It then attaches the right authentication token before sending the request to GitHub. Anthropic described this design on October 8, 2025.